The delete command is typed and waiting in a terminal at a car wash subscription company. Before removing the stored copy of an exposed credential, the engineer wants the running workloads to say which copy they use.

On a Helm install of a Claude Enterprise MCP tunnel with a self-stored connect token (the cluster's credential for connecting), that check comes after the switch to a new Secret. Once no old pod is left and each new pod is Ready, meaning connected to Anthropic, this prints the Secret that each pod reads:

```bash
kubectl -n mcp-tunnel get pods -l app.kubernetes.io/instance=mcp-tunnel,app.kubernetes.io/component=gateway \
  -o jsonpath='{..env[?(@.name=="TUNNEL_TOKEN")].valueFrom.secretKeyRef.name}'
```

The engineer deletes the old Secret only if the output holds the new name and no other. A missing new name, or any additional name, means stop. Installs with a different install name substitute it for `mcp-tunnel`.